Mei has inherited a merged single-cell object from a colleague who left the lab, and she wants to know where the corrected coordinates live and whether clustering was already done. The object came from `integrate_cross_system`, the pipeline function in the sysVI reference of the scvi-tools skill, part of the bio-research plugin in anthropics/knowledge-work-plugins. After training, that function stores the model's latent representation in `adata.obsm["X_integrated"]`, then computes neighbors on it, a UMAP layout and Leiden clusters.

```python
adata.obsm["X_integrated"] = model.get_latent_representation()

sc.pp.neighbors(adata, use_rep="X_integrated")
sc.tl.umap(adata)
sc.tl.leiden(adata)
```

Because `use_rep="X_integrated"` is passed, the neighbor step works from the integrated embedding. Mei can plot the returned object straight away, as the reference's usage example does:

```python
sc.pl.umap(adata_integrated, color=["system", "leiden"])
```